**One Pattern for the Zoom Windows Meeting SDK**

The Zoom Meeting SDK for Windows is a native C++ SDK for embedding Zoom meetings into Windows desktop applications. The partner-built Zoom plugin for Claude, kept in the GitHub repository anthropics/knowledge-work-plugins, documents this SDK in a skill named `zoom-meeting-sdk-windows`. The skill's documentation is based on Zoom Windows Meeting SDK v6.7.2.26830.

The skill's key insight is that the SDK's 35+ features do not have to be learned one at a time. It holds that any of them can be implemented with the same three steps:

1. Get the controller.
2. Implement the event listener.
3. Register it and use it.

This pattern is taught in `concepts/sdk-architecture-pattern.md`, which the skill labels "THE MOST IMPORTANT DOC". The skill describes the file as a universal formula that applies to all features, and says that a developer who understands it can implement any feature by reading the SDK's `.h` header files.

Three further concept documents sit beside it. `singleton-hierarchy.md` is a navigation guide for the SDK's services, which form a tree four levels deep. `custom-ui-architecture.md` explains how rendering works in a Custom UI, covering child HWNDs (window handles), D3D, layout and events. `custom-ui-vs-raw-data.md` is a decision guide for choosing between an SDK-rendered and a self-rendered approach to Custom UI.